A bookkeeper named Hollis closes the books each month for three small clients: one on QuickBooks, one on Xero, and a new florist on Zoho Books. Hollis wants to know whether the florist's close will look different from the other two. In Anthropic's Small Business plugin, kept in the GitHub repository anthropics/knowledge-work-plugins, the month-end-prep skill has a Zoho Books reconciliation reference (`zoho-books-reconcile.md`) that sits beside `quickbooks-reconcile.md` and `xero-reconcile.md` as a sibling. The close sequence is the same for all three, and so is the packet handed over at the end. Two things change for the florist: the reads Claude makes, and the "needs attention" signal that marks unfinished work. They differ because the Zoho Books connector exposes different data from the other two connectors.